The numbers look odd at a language-learning app. Since the code reviewer switched to Claude Sonnet 5, nearly every comment it posts is valid, yet it posts fewer of them, and minor defects such as a miscounted streak slip by. The traces show it still digging through the same files. Its prompt includes "be conservative."

This pattern is the sign of over-filtering. Claude Sonnet 5 can investigate to the same depth while converting fewer of those investigations into reported findings, especially for lower-severity bugs. Precision (how many reported findings are real) typically rises. Measured recall (how many real bugs get reported) can fall, even though the model's underlying ability to find bugs has improved. The place to look is the prompt's reporting bar: the model might be honoring that instruction more faithfully than the earlier model did.